To save a file that Claude created through tool use in a Claude Enterprise chat, take its ID from the message's `generated_files` array and request it from the Compliance API with a Compliance Access Key. This curl command does so:

```bash
curl --fail-with-body -sS \
  "https://api.anthropic.com/v1/compliance/apps/chats/generated-files/claude_gen_file_01TbR8wAcCeFhJkLnPqStUvX/content" \
  -H "x-api-key: $ANTHROPIC_COMPLIANCE_ACCESS_KEY" \
  -H "anthropic-version: 2026-10-21" \
  --output "requirements_summary.csv"
```

An ID from the `files` array uses the same command with the path segment `files` in place of `generated-files`.